**A "Renamed to" notice that keeps returning in Claude Code**

Most users see `Renamed to "code-formatter" in the "your-marketplace" marketplace` a single time, in `claude plugin list` or the `/plugin` details, because Claude Code updates their `enabledPlugins` and `pluginConfigs` keys across user, project, and local scopes. A notice that repeats indicates the plugin is enabled in managed settings, which Claude Code cannot edit. The plugin works under its new name either way, and the message stops after an admin changes `enabledPlugins` in managed settings. The notice originates from the marketplace's `renames` map, which links former plugin names to current ones.